Lucía runs a small MCP server for a ticketing system as a serverless function. It cannot make outbound HTTP calls or keep connections open. Her colleague's agent sits on an office network behind NAT with no public address, yet it should notice new tickets.

Poll delivery in the Model Context Protocol Events extension fits both ends. SEP-3415 (created 2026-10-05, Final) calls poll the floor among its three delivery modes: it works for stateless and serverless servers without outbound HTTP or long-lived connections, and for clients behind NAT with no public endpoint.

The agent sends `events/poll`, a plain request/response call, and keeps the opaque cursor (a server-defined position marker) so that it can resume. The trade-off is latency, which is bounded by the polling interval. Lucía's server also needs a history or a buffer to answer from.